`required` and `enum` shape the parameters of a PHP tool for the Claude API's beta tool runner, the SDK helper that executes tools Claude calls. Inside the `input_schema` of a `BetaRunnableTool` definition, `required` names the mandatory parameters, and any property missing from that list is optional. `enum` sets a property's allowed values. This `get_weather` schema requires only `location`:

```php
'input_schema' => [
    'type' => 'object',
    'properties' => [
        'location' => ['type' => 'string'],
        'unit' => ['type' => 'string', 'enum' => ['celsius', 'fahrenheit']],
    ],
    'required' => ['location'],
],
```